**Q: Haiku 4.5 vs. Haiku 5.5 for agent tasks: pass rate and cost?**

Anthropic ran both on its Claude Managed Agents task set. Claude Haiku 4.5, as served, passed 62% of attempts at $0.041 USD in token cost per attempt. Claude Haiku 5.5 at `medium` effort passed 93% of attempts at about $0.010 USD in token cost per attempt. With cheaper attempts and more of them passing, Haiku 5.5 came out about 84% less per passed attempt.

These numbers come from one run per model, so confirm them on your own tasks. Also work through the migration guide for Claude Haiku 5.5 before switching, since changing only the model ID can cause errors.